**Renumbered MCP errors: `HeaderMismatch` and others**

`HeaderMismatch`, `MissingRequiredClientCapability` and `UnsupportedProtocolVersion` are Model Context Protocol (MCP) errors introduced in earlier drafts of the 2026-07-28 specification revision. That revision renumbered them:

- `HeaderMismatch`: `-32001` to `-32020`
- `MissingRequiredClientCapability`: `-32003` to `-32021`
- `UnsupportedProtocolVersion`: `-32004` to `-32022`

It also added `HeaderMismatchError` to the schema; until then the error had existed only in transport prose.